**Why a script's call hasn't started yet**

A call may be held back because other calls are running or need your answer, or because the agent is busy responding, listing the thread's scripts or ending a script. Whole scripts may be paused when much output has piled up that the agent hasn't read. A thread that does nothing at all may have met a rate limit on the organization's sessions, in which case it stays inactive until the server's later retry of the call. All of this is server behavior for async tools in Claude Managed Agents (beta).